Three weeks after her company closed an acquisition, an in-house lawyer receives a revised list of the target's agreements, with a dozen additions. She built her post-closing tracker earlier and does not want to rebuild it just to cover the new contracts.

The integration-management skill in Anthropic's claude-for-legal corporate-legal plugin handles this through Mode 2, Contract Assignment. She runs:

```
/corporate-legal:integration-management --contracts [--deal [code]]
```

The bracketed `--deal` argument is optional and takes the deal code. Contract assignment has its own initialization, kept apart from the main `--init` mode that builds the phased workplan and consent tracker. Because the two are separate, `--contracts` can be run independently, and it can be run again whenever the contract list changes.